Each line of the rates file in Claude for Manufacturing tells a reader where a commercial rate stands. A line with just a variable name, such as `MFG_BURDEN_RATE`, points to a value read from the environment at run time. One with a value, a giver and a date followed an explicit yes on the approval draft. A value with an assumption is marked "not confirmed", and a rate with nothing to price on goes on the gaps list. These are the four states, one per rate: Set in environment, Confirmed, Placeholder and Not set.